**Editor settings changed by `/terminal-setup`**

`/terminal-setup` in Claude Code does more than install a Shift+Enter keybinding when it runs in VS Code, Cursor, or Devin Desktop. It also updates two editor settings. `terminal.integrated.gpuAcceleration` is set to `"off"` to prevent garbled text in the integrated terminal, and `terminal.integrated.mouseWheelScrollSensitivity` is set for smoother scrolling in Claude Code's fullscreen mode. To reverse the GPU change, restore the value below and reload the editor window.

```json
"terminal.integrated.gpuAcceleration": "auto"
```